An app that creates and updates Zoom webinars asks for the OAuth scope `webinar:write`. One that only views webinar details asks for `webinar:read`, and full webinar access corresponds to `webinar:master`. For the same abilities across all account users, the admin versions are `webinar:write:admin`, `webinar:read:admin` and `webinar:master:admin`. The list belongs to the scopes reference of the Zoom plugin, a partner-built Claude plugin in the anthropics/knowledge-work-plugins repository.